A data scientist at a grocery chain builds demand-forecasting agents and tries to create a new environment for them to run in. The role she signed in with doesn't permit it, and she asks the platform team what her access covers.

Single sign-on on a self-hosted Claude Managed Agents server gives each caller one of three roles, and they fall into two levels of access.

The `admin` role and the server API key, the server's shared key, see and change all agents, skills, sessions, vaults, and memory stores. They also create, change, and delete environments and create environment keys.

A `developer` or `user` sees and changes only the agents, skills, sessions, vaults, and memory stores that the same caller created. With environments, these roles can list them, read them, and run sessions in them.

An administrator therefore creates the environment, and she runs her sessions in it.